A `<use_parallel_tool_calls>` prompt block pushes Claude's latest models to issue independent tool calls together. Their success rate at parallel tool calling is high with no prompting, and such a block can lift it to about 100 percent. An abridged version:

```text
<use_parallel_tool_calls>
If you intend to call multiple tools and there are no dependencies between the tool
calls, make all of the independent tool calls in parallel. However, if some tool calls
depend on previous calls to inform dependent values like the parameters, do NOT call
these tools in parallel and instead call them sequentially. Never use placeholders or
guess missing parameters in tool calls.
</use_parallel_tool_calls>
```